Invezgo's connector for Claude lists six chart and intraday tools for Indonesia Stock Exchange (IDX) data: `chart`, `chart-indicator`, `index-chart`, `intraday`, `intraday-data` and `intraday-index`. Three batch tools are listed as well, named `batch-intraday-data`, `batch-intraday-index` and `batch-order-book`. Like every other tool in the connector, these are read-only according to the Claude marketplace listing.